**Knowing which Rystad cube to ask**

Do I have to know which Rystad dataset holds the answer before I use Rystad Energy - Ask Data in Claude?

No, the plugin handles that step. Rystad Energy - Ask Data, a plugin in the Claude marketplace, finds which of Rystad's data cubes can answer your question, looking among the cubes in your subscription. It can also query a cube for a specific question. What comes back is the figures together with the dimensions, units and filters that were used to produce them, so you can see how each number was cut and measured. Cubes here means Rystad's proprietary datasets, such as UCube and PowerCube.